**Where project tag requests go**

A developer who wants to manage the tags on an organization's Claude projects from code sends requests to paths beneath `https://api.anthropic.com/v1/organizations/apps`. Listing the organization's tag keys, for example, uses this full address:

```
GET https://api.anthropic.com/v1/organizations/apps/project_tag_keys
```

The capability is the project tags feature of the Claude Admin API. It is in beta, and the name of its beta header is `ce-project-tags-2026-10-09`.